An individual target of a Claude Tag bundle can be looked up or removed at /v1/organizations/claude_tag/bundles/{bundle_id}/targets/{target_id}. The lookup is a GET whose result, in the Anthropic Python SDK, has the type `BetaClaudeTagBundleTarget`, and the removal is a DELETE whose result has the type `BetaClaudeTagDeletedBundleTarget`. These requests come from the beta methods `retrieve` and `delete` on `client.beta.organization.claude_tag.bundles.targets`, each called with `target_id` followed by the keyword `bundle_id`.

```python
# client is an SDK client
gone = client.beta.organization.claude_tag.bundles.targets.delete(
    target_id, bundle_id=bundle_id
)  # BetaClaudeTagDeletedBundleTarget
```